Removing a channel's scope and deleting memory notes don't erase everything after protected health information is posted where Claude could read it in Slack. A session in a different channel may have found the message through search and kept it in its transcript, and the workspace's stored memory may also retain it. To have this leftover Claude Tag data deleted, the organization sends the workspace name, the channel, and the message's time to privacy@anthropic.com. Claude Tag is Anthropic's Claude app for Slack channels.